# Briefing: the 25 required charts in number order

**Context.** In Anthropic's financial-services repository, the equity-research plugin's initiating-coverage skill has Claude generate charts in Task 4. At Step 5, Claude runs the Python function `create_chart_index()`. Its output, `chart_index.txt`, records the 4 mandatory, 25 required and 10 optional charts for the equity research report. The required list runs as follows.

**Charts 01–04: stock and revenue.** Chart_01 shows stock price performance over 12–24 months. The revenue growth trajectory is chart_02, followed by revenue by product (03) and revenue by geography (04).

**Charts 05–09: the company.** A company overview/timeline (05) comes first, then the key milestones timeline (06), organizational structure (07), product portfolio overview (08) and customer segmentation (09).

**Charts 10–14: margins, cash and scenarios.** Gross margin evolution is chart_10 and EBITDA margin progression is chart_11. The free cash flow trend (12), operating metrics dashboard (13) and Bull/Base/Bear scenario comparison (14) finish this run.

**Charts 15–18: the market.** Market size evolution (15) tracks the total addressable market, abbreviated TAM. After it come the competitive positioning matrix (16), market share breakdown (17) and competitive benchmarking (18).

**Charts 28–34: valuation.** Two charts cover the discounted cash flow (DCF) analysis: a sensitivity heatmap (28) and a valuation waterfall (29). Two draw on comparable companies: the trading comps scatter plot (30) and peer multiples comparison (31). The last three are the valuation football field (32), price target scenarios (33) and historical valuation multiples (34).

**Entry format.** Each line of the list pairs a file name with a title, as in these entries:

```python
"chart_01_stock_price_performance.png - Stock Price Performance (12-24M)",
"chart_15_market_size_evolution.png - Market Size Evolution (TAM)",
"chart_28_dcf_sensitivity_heatmap.png - DCF Sensitivity Heatmap [MANDATORY]",
```